**"Third way engineering": agents that repair their own code**

Teams that automate work with language models tend to fall into two camps, in the view of Aaron Dignan, VP of Product & AI at the personal finance company Rocket Money. Some go "all in" on agents, and others stay stuck in a fully programmatic approach. Dignan considers neither right, and he calls the philosophy behind Rowan, Rocket Money's Claude-based financial agent, "third way engineering."

His argument rests on a thought experiment. Suppose superintelligence arrived tomorrow and was asked to cancel subscriptions. Dignan reasons that it would not treat every cancellation as a novel agentic problem; it would almost certainly write code to automate the task. His conclusion: "Let's behave as if that intelligence is already here, and build accordingly."

At Rocket Money the idea takes the form of self-healing code, meaning deterministic code paired with an agent that repairs it. Chase Adams, VP of AI Engineering, described it this way: "A cancellation should be codified into a procedure a computer runs over and over until it breaks, usually because a website changed. At that point an agent steps in, figures out where it broke, self-heals the process, and turns it back into code so it can run on autopilot again." Code handles the routine runs, and the agent's job begins when the procedure fails and ends when working code exists again.

The pattern crystallized for the Rowan team when they saw Agent Skills, which let them package executable scripts alongside instructions instead of supplying prose alone.